# Troubleshooting: a `server_tool_use` block has no result

**Symptom.** A Claude API response holds a `tool_use` block for one of your client tools, the tools your code runs. It also holds a `server_tool_use` block, which records a call to a server tool, but no result block accompanies that call.

**Why it looks wrong.** Server tools are run by Claude internally, and their output is incorporated directly into the response with no extra interaction from the user. A call with no result can therefore seem like a failure.

**Cause.** The server tool call has not completed yet. This combination of blocks is valid, and the missing result block arrives in a later response.

**Fix.** Run the client tools and continue the conversation:

1. Append the response's `content`, unchanged, as an `assistant` message.
2. Add a `user` message made up of nothing except the `tool_result` blocks for the client tools.
3. Send the same `tools` array as before.

If Claude called the server tool directly, the API executes it while handling this request, and the next response opens with its result block.

**What to avoid.** Do not add text after the results. It ends the turn early, and for a directly called server tool the request fails with a 400 error naming the unresolved tool.

Do not write an `is_error` result for the server tool either. That flag is how you report client tool failures. When a server tool really does fail, for instance through a network problem in web search, the API delivers the error within the tool's own result block. Most of the time, Claude then tries another route or explains the problem to the user.